The manager of a hotel is preparing guest feedback interviews and wants the invitation to open with the hotel's own warm greeting. He asks whether the line telling guests that they will talk to an AI can be taken out.

In Tracy AI Interviewer, Qode's plugin in the Claude marketplace, it cannot. Every invitation and every interview starts with a fixed notice that the participant is speaking with an AI. The host, the person who sets up the interview, cannot remove it. A guest therefore meets the notice at the start of the invitation and again at the start of the interview. The manager can still review and edit the interview questions in the chat before saving, but the AI notice stays in place.